Job postings at Mei's logistics company all sound alike, because the recruiters copy an old template and swap the title. Hiring managers complain that the ads say little about what their teams really do.

Mei, who runs recruiting, can set up a job description generator as a project in the Claude app. A project is a workspace with a knowledge base, meaning uploaded files that Claude references across all of the project's chats. She gathers past job descriptions, team charters and internal headcount request documents and uploads them under "Context" or "Files". Then she drafts each new description with Claude in a chat inside the project, so the text reflects the team's actual work and culture. On Claude for Work plans (Team and Enterprise), she can also click "Share" to give her recruiters the same project.